A three-month pilot at an architecture firm has ended, and the special Claude Code setup written for the pilot team is no longer wanted. Henrik, the firm's systems administrator, needs his cleanup script to remove it.

The Anthropic Python SDK has a beta method for removing the Claude Code managed settings of one RBAC (role-based access control) group: `client.beta.organization.claude_code.managed_settings.rbac_groups.delete(rbac_group_id)`. Henrik passes the pilot group's ID, and the SDK sends DELETE /v1/organizations/claude_code/managed_settings/rbac_groups/{rbac_group_id}.

```python
def remove_group_settings(client, rbac_group_id):
    groups = client.beta.organization.claude_code.managed_settings.rbac_groups
    return groups.delete(rbac_group_id)
```

The call takes only `rbac_group_id`. It returns a `BetaDeletedClaudeCodeRBACGroupManagedSettings`, which is a separate type from the `BetaClaudeCodeRBACGroupManagedSettings` that `retrieve` and `set` give back, so Henrik's script handles the deletion result on its own.